Two labmates have different needs. One is writing a fellowship application that calls for systematic planning. The other already has a plan and only wants to know how risky it is. Should they take the same route?

The scientific-problem-selection skill in Anthropic's Bio-Research plugin says no. Its meta-framework, Skill 9, recommends the complete workflow through Skills 1-8 for starting a new project from scratch, a major pivot or reframe, grant or fellowship applications requiring systematic planning, thesis committee meeting preparation, startup planning, or whenever a comprehensive, documented process is wanted. The fellowship applicant fits that list.

Individual skills are recommended when someone is at a specific stage, wants a quick consultation on one aspect, is updating one component of an existing plan, or is teaching or learning one concept. The second labmate needs only risk assessment, so Skill 2 alone serves.